A Go developer at a game studio sends events to an agent session and wants to find those calls in the team's tracing tool. She searches for "beta" and for the method name as written in her code, and gets nothing back.

OpenTelemetry spans for Claude requests take the name of the request's API method. The name is `anthropic.` followed by the method's path in the API reference, with dots in place of slashes and with `beta` left out.

Her call in the Anthropic Go SDK is:

```go
client.Beta.Sessions.Events.Send()
```

It sends a request to send session events, and its spans are named `anthropic.sessions.events.send`. The spelling of the method varies by SDK language: Java uses `client.beta().sessions().events().send()`, PHP uses `$client->beta->sessions->events->send()`, and Ruby uses `client.beta.sessions.events.send_()`. All of them produce that same span name, so one search finds these calls regardless of language.